**Finding out when a project lost its label**

A research lab manager sees that one Claude project no longer shows its grant code, and a neighbouring project shows a different code than last month. She asks a developer to find when each change happened. The grant code is a tag key, and the Compliance API activity feed (`GET /v1/compliance/activities`) writes a `claude_project_tags_updated` record when the tags on a project change.

The developer filters with `activity_types[]=claude_project_tags_updated` and matches `claude_project_id` to the projects in question. For the missing code, he checks `removed_claude_project_tag_key_ids`, the tagged IDs of keys whose value was taken off the project. For the altered one, he reads `set_claude_project_tag_key_ids`, which lists keys whose value was set or changed. Both are optional arrays of strings, so his code must cope with either being absent.